**Surely `ccr_agent_proxy_profile_updated` fires on any edit to a Claude Tag Bundle? That's the only event I subscribe my report to.**

It covers less than that. The Activity Feed records `ccr_agent_proxy_profile_updated` ("proxy profile" means Bundle) when a Bundle's instructions, repositories, or plugins change.

Credentials and domain entries have their own events: the `ccr_agent_proxy_credential_` family for credentials, and the `ccr_agent_proxy_rule_` family for domain entries and for the hosts and paths that get a credential. Add both families to your report.

To tie them to one Bundle, use `profile_id`. These `ccr_agent_proxy_` events hold the Bundle's `id` there, except for some replaced secrets. The Claude Tag API is in beta for Claude Enterprise organizations only.